`ScopeID` is the field of `anthropic.BetaFileListParams` that ties a file listing to one Claude Managed Agents session (beta) in the Anthropic Go SDK. It is set to the session ID, alongside `Betas` containing `anthropic.AnthropicBetaManagedAgents2026_04_01`. `client.Beta.Files.ListAutoPaging` takes these params and gives back an iterator: `Next()` advances, `Current()` yields a file, and `Err()` is checked once the loop ends.

```go
files := client.Beta.Files.ListAutoPaging(ctx, anthropic.BetaFileListParams{
    ScopeID: anthropic.String(session.ID),
    Betas:   []anthropic.AnthropicBeta{anthropic.AnthropicBetaManagedAgents2026_04_01},
})
for files.Next() {
    f := files.Current()
    fmt.Printf("%s %q\n", f.ID, f.Filename)
}
if err := files.Err(); err != nil {
    panic(err)
}
```